**Q: Every time I open a new terminal I have to set my Claude API key again before `ant` works. How do I make it stick? I use zsh on one machine, bash on another, and Windows at work.**

The `ant` CLI reads the key from `ANTHROPIC_API_KEY`, so save that variable permanently on each machine.

For zsh:

```bash
echo 'export ANTHROPIC_API_KEY=sk-ant-api03-...' >> ~/.zshrc
source ~/.zshrc
```

For bash, the file is `~/.bashrc`:

```bash
echo 'export ANTHROPIC_API_KEY=sk-ant-api03-...' >> ~/.bashrc
source ~/.bashrc
```

On Windows, use `setx`:

```powershell
setx ANTHROPIC_API_KEY "sk-ant-api03-..."
```

After `setx`, open a new terminal, because the change takes effect there.